**`PermissionRequest` hooks in Claude Code 2.1.361**

`PermissionRequest` hooks, which answer permission requests in Claude Code, were given a narrower reach in version 2.1.361 (January 6, 2027). The release changed them to answer only for ask rules and `PreToolUse` hooks that come from their own settings level or below. In every other case the hook does not answer: the user is asked, or `claude -p` refuses.